**Idles that leave completion unknown**

A Claude Managed Agents (beta) session can go idle because it waits on the client, because it reached its budget, or because the agent gave up on an error. After a dynamic workflow run has ended, an idle of any of these kinds reveals nothing about whether the agent has processed the server's ending notice for that run, so a client must not treat it as completion. On the `session.status_idle` event, the corresponding stop reasons are `requires_action`, `budget_reached` and `retries_exhausted`.